The tokenizer that arrived with Claude Opus 4.7 packs fewer words into each token than its predecessor did. On this current tokenizer, 1M tokens corresponds to roughly 555k words, or about 2.5M Unicode characters. Models released before Claude Opus 4.7, including Claude Opus 4.5, fit about 750k words into 1M tokens. Both figures are approximations rather than exact conversion rates.